Every few weeks, designers at an architecture firm ask again for a connector that Tobias, who manages the firm's Claude Enterprise organization, has already refused. He wants his next refusal to be the last one.

The Deny Connector Request endpoint, `POST /v1/organizations/connector_requests/{directory_connector_id}/deny`, has an optional boolean body parameter for this. With `block` set to `true`, the call denies the waiting members and also sets a Connector Request Block on the connector, so members can no longer ask for it. The default is `false`: leaving `block` out denies the members without setting a block.

Tobias needs an Admin API key with the `write:connector_requests` scope and the header `anthropic-beta: ce-connectors-2026-09-16`. The endpoint belongs to the beta Connectors API, which serves Claude Enterprise organizations only and excludes Claude Platform (Claude Console) organizations and organizations with HIPAA readiness enabled.